**Q: Our nonprofit tracks program stats in a big spreadsheet, and every board meeting I watch people's eyes glaze over at the rows of numbers. Can Claude do anything better than a table?**

Yes. In the Claude app, Claude can take a spreadsheet of program statistics and produce presentation-ready charts, infographics, dashboards, trend analyses and impact visualizations. It does this by pairing two abilities: analyzing patterns in your data and using file creation tools to build the deliverables. Claude Academy's "Visualize program data" use case presents this as an alternative to showing stakeholders numbers in static spreadsheets, so that program satisfaction and organizational performance can be read at a glance. Upload your data as an XLSX or CSV file, and make sure code execution and file creation is enabled in settings.